**Why triage routing in a Slack channel gets better**

When Claude Tag sends a request to the wrong owner and someone corrects it, later routing becomes more accurate once that correction is stored for the channel. Answers to requests work from a similar base, namely the matters that the Slack channel has settled before. Claude finds those in two places: the channel's own earlier threads, and the saved record for that channel, which is called channel memory.